An online bike shop runs a support assistant on Claude Managed Agents. Its developer wrote a timer that declares a conversation dead after ten quiet minutes and starts over. Customers returning from lunch find themselves explaining a bent wheel a second time.

The timer is guessing at something that the platform defines. A session, one of the core pieces of Claude Managed Agents alongside agents, environments and vaults, has a lifecycle with status transitions. Idle and terminated each have their own semantics, and there are rules for resuming.

The fix is to base the shop's logic on session status and drop the home-made clock. The developer should handle idle and terminated as separate cases, and check the resume rules before deciding whether a returning customer can continue. The transitions, both meanings and the resume rules are laid out at `https://platform.claude.com/docs/en/managed-agents/sessions.md`.